"Projects redesigned: from folder to conversation" is Anthropic's launch announcement for the redesigned Projects in Claude, published at https://claude.com/blog/projects-redesigned. It explains the thinking behind making a project a conversation with Claude. In that design, a project is one ongoing conversation where you tell Claude what needs doing and it starts a thread for each task. Projects are in public beta on Pro, Max, Ultra, Team, and Enterprise plans.